Issuers and rules in Workload Identity Federation for the Claude API divide up an organization along different lines. A federation issuer registers an OIDC identity provider, and the typical practice is one issuer for each environment: a production EKS cluster, a staging cluster, and GitHub Actions count as three separate issuers. A federation rule binds an issuer to a service account, and a single issuer can have many rules, one for each team, namespace, or permission level.